"Cross-Product Environment Variables (Hub)" is a reference file in the general skill of the Zoom plugin, a Claude plugin for planning, building and debugging Zoom integrations. It sits in the anthropics/knowledge-work-plugins GitHub repository at `partner-built/zoom-plugin/skills/general/references/environment-variables.md`. The file serves as a normalization map of common `.env` keys across Zoom products, listing each variable with its typical products and where to find its value. Product-specific details are left to each product skill, which keeps its own `references/environment-variables.md` file.